A member of a Team or Enterprise organization who can't move a project from standalone Claude Design (claude.ai/design) to Claude should look at what is enabled. One capability has to be on for the whole organization, and on Enterprise plans with custom roles it also has to be part of the member's role. That capability is artifacts, the form every moved project takes.